About 15-30 minutes is Anthropic's estimate, given on January 29, 2026, for building and testing a first working skill for Claude. Skills let a user teach Claude a workflow once so that Claude applies it consistently. The figure applies to someone who knows the top 2-3 workflows they want to automate, and it assumes that the work is done using the skill-creator.